**Q: A colleague told me scheduled deployments for Claude Managed Agents were announced in June 2026, together with something about credentials. Did she have that right?**

She did, according to the examples bank of Anthropic's launch-your-agent skill. That file, `examples-bank.md`, lists the blog post "What's new in Claude Managed Agents" (https://claude.com/blog/whats-new-in-claude-managed-agents) as the announcement of two things, dated June 2026: scheduled deployments and env-var vault credentials. The second item is the credentials feature she mentioned.

A scheduled deployment is what the skill uses when an agent should run on a clock. The bank itself was collected on 2026-06-14 and lists the post among its other references.